**Q: Our dependency report shows Jackson 2.19.4 arriving with the Anthropic Java SDK. I take it that's a hard minimum and anything lower breaks?**

No, 2.19.4 is only the default. The Anthropic Java SDK depends on Jackson 2.19.4 unless your build overrides it, but its compatibility range starts lower, at Jackson 2.13.4, and covers anything higher. Jackson appears in your report because the SDK uses it to serialize and deserialize JSON.

Two cautions apply if you go below the default. When the SDK detects an incompatible Jackson version at runtime, it throws an exception. Older Jackson releases also have bugs that can affect the SDK, and the SDK doesn't work around all of them, so you are expected to upgrade Jackson in those cases.